An undisclosed piece of material litigation, a hole in the chain of IP ownership, or a change-of-control clause that needs consent from a major customer can each alter what an M&A deal is worth or how it is structured. Findings with that effect earn the top rating, Red, under a red/yellow/green house scheme. This calibration applies only when the team uses that three-color scheme, and it comes from `diligence-issue-extraction`, a data-room review skill in the corporate-legal plugin of Anthropic's claude-for-legal repository.